**Q: What shape does Claude get for a tool's output in the Ruby MCP client tutorial, and what if the tool failed?**

Each output goes back as a `tool_result` hash. The Ruby Model Context Protocol (MCP) client tutorial builds it this way:

```ruby
{ type: "tool_result", tool_use_id: tool_use.id, content: result_text, is_error: is_error }
```

`tool_use_id` is the `id` of the tool-use block in which Claude requested the call, and `content` is the text taken from the tool's output. A failure uses the same shape: `is_error` carries the MCP result's `isError` flag, which the tutorial reads from the `call_tool` return value with `result.dig("result", "isError") == true`. Mind the spelling, as MCP uses `isError` and the hash for Claude uses `is_error`.